**I publish a Claude Code plugin as a zip, and users report "Plugin archive integrity check failed". What do I change on my side?**

Your marketplace entry's `archive` source pins a `sha256` value, and the file users download doesn't match it. First confirm that the URL serves the file you meant to publish. Then recompute that file's digest:

```shell
shasum -a 256 my-plugin.zip
```

In PowerShell, use:

```powershell
Get-FileHash -Algorithm SHA256 my-plugin.zip
```

Put the result in the `sha256` value of the marketplace entry. Users can pick up the corrected entry by running `/plugin marketplace update <name>` in a Claude Code session and retrying the install.